A finance partner supporting a software team is asked whose account will absorb the cost of new security scans, the individual developers' or a shared one. For the Claude Security plugin for Claude Code, it depends on which capability runs, according to Anthropic's changelog entry of Nov 24, 2026, which announced all three in beta. Each run of triage, which checks an existing list of scanner findings, counts toward the usage of the person running it. Each run of attack surface analysis counts the same way. Pull request review is different: it counts toward the account that owns the credential used by the GitHub Actions job. To learn where review usage will land, he asks the team which account owns that credential.